**Q: Before I flip my Claude profile to public, what exactly will people see? And do they need a Claude login to look at it?**

A public Claude profile shows other people your username, name, profile photo, bio, links, achievements, and collections. It also shows the artifacts you've added, along with their view, reuse, and heart counts. No login is needed: people who aren't signed in can see the profile too, but the page doesn't show them your name, photo, or heart counts. Profiles can't be viewed in some regions. Claude profiles are in beta on Ultra plans, and making one public requires a Pro, Max, or Ultra plan and isn't available in all regions.